**Q: Could someone show me a whole function for reading a resource in a Python MCP client? I've seen fragments, but I'd like to see how they fit together.**

Here is the `read_resource` method that the Claude Academy course "Introduction to Model Context Protocol" adds to its Python Model Context Protocol (MCP) client, along with the two imports added for it:

```python
import json
from pydantic import AnyUrl

async def read_resource(self, uri: str) -> Any:
    result = await self.session().read_resource(AnyUrl(uri))
    resource = result.contents[0]

    if isinstance(resource, types.TextResourceContents):
        if resource.mimeType == "application/json":
            return json.loads(resource.text)

    return resource.text
```

It requests the resource from the MCP server by URI, then takes the first item in the `contents` list. A text resource with the MIME type `application/json` comes back as a parsed object. In other cases the function returns the raw `resource.text`.